**Q: New to Render here. If my app needs a config value changed or a different plan, is that something the Claude connector handles, or does it only create new things?**

It handles changes to existing infrastructure too. The Render connector in the Claude marketplace, which is Render's official MCP server, can update environment variables, and its tool for that is `update_environment_variables`. It can also update compute plans. Both kinds of change are requested in natural language from an AI app or agent and are scoped to a workspace that you choose.